On the second shift, a junior estimator types up a quote while the sales manager stands behind him and agrees to release it. The estimator asks why Claude wants a name at all, since it could read one off his login.

The Claude for Manufacturing plugin gives its reason in its shared reply rules: the person at the keyboard is often not the person whose name belongs on a quote release or a supplier award. Here the login belongs to the estimator, while the yes came from the manager. A name drawn from the session account would credit the wrong person. For that reason the plugin's skills ask who approved and never infer it, and the estimator answers with the manager's name, which is what gets recorded.